Two colleagues at a property agency each want a picture in the first message their agent receives. One uploaded a floor plan earlier and has its ID. The other has a listing photo that sits at a web address. Neither wants to paste encoded image data into the configuration.

Both cases are covered by the `anthropic_beta_deployment` resource of the Anthropic Terraform provider, which binds an agent to the initial events sent to each new session. An image in an initial user message can use `source.file`, whose `file_id` is the ID of a previously uploaded file. It can instead use `source.url`, whose `url` is the URL of the image to fetch.

```terraform
content = [
  { image = { source = { file = { file_id = "<file_id>" } } } },
  { image = { source = { url = { url = "<image URL>" } } } },
]
```